A Claude Design project can come into being in four ways, which the Claude Compliance API reports as "direct", "duplicate", "remix", and "template_from_project". The value sits in `creation_method`, next to the project's ID and, optionally, its kind ("project", "template", or "design_system"). These fields belong to the `DesignProjectCreated` object in the `GET /v1/compliance/activities` feed. A partial entry:

```json
{
  "type": "design_project_created",
  "creation_method": "direct",
  "design_project_id": "design_proj_01HX...",
  "project_type": "project"
}
```